This PostToolUse hook for Claude Code runs Prettier after Claude uses the Edit or Write tool. It goes in `.claude/settings.json`, and it requires jq. The command uses jq to extract `.tool_input.file_path` into a variable and then passes that path to `npx prettier --write`.

```json
{
  "hooks": {
    "PostToolUse": [
      {
        "matcher": "Edit|Write",
        "hooks": [
          {
            "type": "command",
            "command": "file=$(jq -r '.tool_input.file_path') && npx prettier --write -- \"$file\""
          }
        ]
      }
    ]
  }
}
```